It is the evening before a virtual training, and Omar, a site reliability engineer, does not want to spend the opening minutes fighting installers while everyone else builds. He needs to know what his laptop must have ready.

For Anthropic's Claude Code, Level 2 workshop, the preparation is specific. Claude Code should be installed and signed in with any paid Claude plan, and Anthropic says to use the company's plan if there is one. The laptop also needs git and Node. Omar needs a GitHub account that can add a GitHub Action to a repo, and the workshop includes setting up automated code review in GitHub. Finally, he should run his first prompt before the session starts, so he is ready to build from the first minute.